A catering company's error log keeps showing the same line, and the developer suspects the supplier-ordering tool is flaky:

```
Tool execution was interrupted before completion. Please retry.
```

The timestamps line up with moments when a chef pressed Cancel. The app runs as a multiagent session on Claude Managed Agents (beta), and the cancelled helpers were child threads blocked on `requires_action`, waiting for an order approval or a custom tool result. A `user.interrupt` against such a thread closes every pending tool call with an error tool result carrying exactly that text. A helper with three calls pending gets three of them.

The thread then re-emits `session.thread_status_idle` with `stop_reason: end_turn`, without the model being sampled. The log can label these entries as interruptions, separate from real tool failures. Threads of a workflow run (dynamic workflows) follow their own interrupt rules.